**Validation and typing of elicited input in MCP servers**

Once a user has answered an MCP elicitation form, the server needs a result it can work with. TypeScript developers get schema checking done for them: Ajv validates every `accept` response against the schema they requested, as part of the SDK's `server.elicitInput()`. Python developers using fastmcp receive a typed discriminated union, `AcceptedElicitation[T] | DeclinedElicitation | CancelledElicitation`, from `ctx.elicit()`. Both behaviors are described in the elicitation reference of Anthropic's `build-mcp-server` skill.